An MCP server, meaning a server that speaks the Model Context Protocol, exposes a third party's capabilities to a Claude Managed Agents agent in standardized form. Asana, GitHub and Linear are examples. The credentials for these servers are kept in vaults, the credential stores that Anthropic manages for you. Every vault credential belongs to a single MCP server URL, and that URL is what Anthropic uses to decide which credential goes with which declared server.